`thinking` and `redacted_thinking` blocks can be stripped from kept turns when they would fail the prefix check, the test that Claude models with preserved thinking (such as Claude Fable 5.1) apply to sent-back thinking. This arises after your own summary, after a cut, or after pausing following threshold compaction. Delete only those two block types and leave the turns' other blocks in place. The alternative is `prefix_mismatch_behavior: "drop_block"` (beta header `thinking-binding-controls-2026-08-01`) on every request containing those turns. Under both approaches Claude reads the turns without that thinking, and output tokens can increase.